# Decision guide: which role does a Claude Tag task need?

Claude Tag is Claude in Slack. An access bundle groups the credentials, plugins, repositories, domains, and instructions Claude uses, and it is bound to scopes such as a channel. Match the task to the least role that covers it.

**The person needs to pair a workspace, edit channel name patterns, or change which channels Claude can search.** Only an Owner can do these.

**The person needs to create bundles and bind them to scopes.** An Owner or a Claude Tag admin can. On the Enterprise plan, an Owner delegates this through the **Claude Tag Admin** permission.

**The person needs to set up one team's channel.** Make them a channel manager. In assigned channels they set the default model, repositories, channel instructions, and **How Claude participates**, create a bundle for the channel, and edit credentials or plugins in a bundle created for it. The role stops there. It doesn't extend to pairing a workspace, editing a bundle's repositories, domains, or instructions, adding or changing channel rules, setting guest channels to **Full access** or back to **Inherit**, changing scope page settings like the **Enable Claude Tag** switch, or adding managers.

**The person needs to write channel memory, manage scheduled jobs, or remove Claude.** Membership in the channel is enough. Members can create, list, or disable jobs, and can run `/remove` unless the Slack admin restricts it. A job uses the channel's credentials, so it gives its creator no reach beyond the channel's own.

**A common mistake:** assigning the built-in **Admin** role to delegate Claude Tag administration. That role doesn't include **Claude Tag Admin**. Its holders get the actions of a channel member, in channels they belong to.